A logistics company shows live agent replies in its dispatch console through a Go service and is now writing a second client in TypeScript. The developer porting the code wonders who tracks which message each text fragment belongs to.

With event deltas in Claude Managed Agents (beta), the answer depends on the SDK language. Event deltas are the `event_start` and `event_delta` events that preview a message while it is generated. All the SDK accumulator helpers handle the content-block `index`. The Go, Java, Ruby, and C# helpers go further and key the growing preview by the event's `id`, written `ID` in C# and Go.

The Python, TypeScript, and PHP helpers leave that map to the developer. So the TypeScript port needs its own map of previews by event `id`, and it folds each delta into the entry whose key matches the delta's `event_id`.